Tomás wanted Claude to rename a function across sixty files with one script instead of sixty separate edits. He switched on the experimental option for that, but a notice appeared near the top of his Claude Code session, and he scrolled past it without reading the ending.

The option is Code Mode, in which Claude writes JavaScript that makes the tool calls and Claude Code runs it. The notice reads:

```text
Code Mode (experimental) isn't available
```

It means that Claude Code started this session without Code Mode. The reason follows on the same line, and Tomás doesn't need to scroll back for it, because `/status` shows the reason too. He makes the change that the reason calls for and then starts a new session. If the reason is not among the listed troubleshooting reasons, he checks Code Mode's requirements instead.